**Q: Our LLM gateway answers 403 to beta headers it doesn't recognize, and now every single message in Claude Desktop fails. I assumed the app would fall back by itself. Why doesn't it?**

For MCP tool search, the fallback depends on the status code. Tool search loads MCP tool schemas on demand, and in Claude Desktop on 3P (third-party deployments) it adds `tool-search-tool-2025-10-19` to the `anthropic-beta` header, deferred tool loading, and `tool_reference` content blocks.

If the gateway refuses that shape with HTTP 400 or 422, the session sends the request again without tool search. With any other status, including your 403, each message fails. To recover, set `toolSearchEnabled` to `false` and have users quit and reopen Claude Desktop. Both steps are needed before messages go through again.